Reading Shopify stock for many products takes repeated calls, one per product, covering whichever products a given run requires. The loop is necessary because `get-inventory-levels` takes a single `productId` per call, as stated in the inventory-planner skill of Anthropic's Small Business plugin. What the skill collects this way is the inventory level of each variant at each location.